A cardiologist has agreed to lead a trial at her clinic, and her staff will do most of the day-to-day recording. She asks whether late or mistaken entries would be on her or on them. The example wording in Section 10.1.9.1 of the NIH/FDA Phase 2 and 3 clinical trial protocol template, found in Anthropic's anthropics/healthcare repository, divides it this way. Data collection is the responsibility of the clinical trial staff at the site, under the supervision of the site investigator. The investigator, in turn, "is responsible for ensuring the accuracy, completeness, legibility, and timeliness of the data reported." This is example text offered as a guide, so a given protocol can adopt it as written, tailor it to the trial, or delete it if it does not fit.